The same setup instructions worked for four of the five engineers on a freight-invoice matching tool. On the fifth laptop, the status command names a credential other than Amazon's.

When Claude Platform on AWS is configured in Anthropic's `ant` CLI (1.42.0 or later) and `ant auth status` shows something else, a higher-ranked setting is present. Each of these wins over the AWS settings: `ANTHROPIC_API_KEY`, `ANTHROPIC_AUTH_TOKEN`, `ANTHROPIC_PROFILE`, the `--profile` flag, a Workload Identity Federation variable, `ANTHROPIC_GOOGLE_CLOUD_PROJECT`, `ANTHROPIC_GOOGLE_CLOUD_WORKSPACE_ID` and `ANTHROPIC_GOOGLE_CLOUD_LOCATION`. All of them must be removed.

```sh
unset ANTHROPIC_API_KEY ANTHROPIC_AUTH_TOKEN ANTHROPIC_PROFILE
unset ANTHROPIC_GOOGLE_CLOUD_PROJECT ANTHROPIC_GOOGLE_CLOUD_WORKSPACE_ID ANTHROPIC_GOOGLE_CLOUD_LOCATION
ant auth status
```

The engineer also clears any federation variables and drops `--profile` from aliases and scripts. Blanking is different from unsetting: `ANTHROPIC_API_KEY=""` still wins its slot and authenticates with an empty key.